# Review comments on a draft MCP working group charter

These comments review an imaginary draft charter for a new Model Context Protocol (MCP) working group against the operating rules for all groups.

> "Where this charter and the project's group rules differ, this charter wins."

Remove this. The rules came in through SEP-2149, a Specification Enhancement Proposal (SEP), and a charter cannot override them. Anyone who wants them changed needs a Process SEP.

> "Decisions are advisory and reached by rough consensus."

That describes an interest group, whose decisions are non-binding. A working group's decisions bind within its scope and move from lazy consensus to a vote and then to escalation.

> "Sponsor: one Core Maintainer."

One is too few. The group and its leadership need at least two Core Maintainers as sponsors, or a single Lead Maintainer.

> "The member list will be kept in a spreadsheet."

Member lists belong in the access repository, https://github.com/modelcontextprotocol/access, which drives Discord roles and GitHub team membership.

> "The Lead reports once a year and settles blocked decisions personally."

A working group Lead posts an update quarterly and sends blocked decisions to Core Maintainers with clear context. The draft should also reflect that the Lead drives the group's proposals through the SEP process to resolution, keeps the charter's Active Work Items current as the group's roadmap, feeds that roadmap into the project roadmap, and regularly confirms the group's direction with at least one Core Maintainer.